**We measured our system prompt at about 1,000 tokens on an older Claude model. Planning an upgrade to Claude 4.7 now. Same text, same count, right?**

Expect a higher count. Claude 4.7 and later models, along with Claude Mythos Preview, use a newer tokenizer, which determines how text is encoded into tokens (the smallest units a model processes). It produces approximately 30 percent more tokens for the same text than earlier models do. Your 1,000-token measurement therefore understates the new figure, which would be somewhere around 1,300. Treat that as a rough guide, since 30 percent is an approximation and characters per token also vary by language. Run token counting with the model you are upgrading to for the exact total.